# Decision guide: who can fix an import or export problem in Claude Desktop?

Claude Desktop connected to Claude for Government has two ways to bring data in: the web app import from Claude for Government Web, and a zip file exported on another computer. Some problems end with an update, some need your administrator, and some need Anthropic.

| Symptom | Try yourself | If that fails |
| - | - | - |
| The web app import says the export exceeds the import size limit | Update to 4.29.0 or later and rerun | Administrator asks Anthropic for help |
| No **Import & export** page in **Settings**, or import is off | Update to the latest version | Administrator asks Anthropic to enable the import |
| No **Sign in to Claude for Government Web…** button in the import dialog | Go straight to your administrator | Administrator asks Anthropic to enable the web app import |
| You want to export, but the **Import & export** page or **Export…** button is missing | Update to the latest version | Administrator turns on **Export and import between computers** |
| The zip import says "Not allowed by your organization" | Decide whether you need that data | Administrator allows that kind of data |

A missing **Import & export** page appears in two rows, so tell your administrator what you're trying to do. For the import from the web app, the request goes on to Anthropic. For an export, the administrator turns on the setting.

After an administrator allows a blocked kind of data, three steps remain for you: restart Claude Desktop, import the same zip file again, and click **Import as my own**.